Older iOS samples and docs for the Zoom Contact Center SDK can show an error callback that has been deprecated, so its presence in that material does not mean it is current. This finding comes from checks against Zoom's samples and SDK packages, recorded as a drift signal in `samples-validation.md`, a reference in the contact-center skill of Claude's partner-built Zoom plugin.